A database migration agent on `claude-opus-5-6` runs long enough that its conversation is summarized on the server partway through a job. The developer expected the shorter context to refill the agent's token allowance, but the agent still wraps up on its original budget.

Two Claude Platform features meet here. Server-side compaction summarizes earlier conversation content. A task budget (beta header `task-budgets-2026-03-13`) is an advisory token allowance for one turn, meaning everything Claude does in response to a user message without tool results.

Compaction during a turn does not reset the budget: tokens the turn consumed beforehand still count, so `total` should cover the whole turn. Tokens from before the turn do not count, even when a compaction at its start summarizes them. Today, that exclusion applies only to the budget carried across a server-side compaction; earlier turns' history still counts while it remains in the context.